The `task` parameter on `CallToolRequest` is how a client opted into task augmentation, request by request, in the experimental `2025-11-25` tasks feature of the Model Context Protocol (MCP). Under protocol version `2026-06-30` with the Tasks extension (`io.modelcontextprotocol/tasks`), the parameter is removed. SEP-2663 (created 2026-04-27) says servers MUST ignore it and treat the field as unknown rather than use it as an opt-in. Task creation in the extension is server-directed, with the client signaling support through its per-request capabilities.